An engineering firm keeps one agent session open all week for a bridge design. On Friday the agent launches an overnight simulation through an MCP server. By morning the session is idle with an error, and the script never received the simulation's result.

The simulation ran as an MCP Task, a long call that an MCP server runs in a Claude Managed Agents session with async tools (beta, header `managed-agents-2026-04-01`). If the session requires reauthentication before an MCP Task ends, the session goes idle with an error and the script doesn't get the result.

On first-party Claude Managed Agents, that can occur once a session is several days old, which matches a session opened on Monday. The firm should start long MCP Tasks in a new session rather than in the week-old one. Claude Platform on AWS has a different timing rule.